**Tracking accounts and organizations through Claude for Government audit events**

To follow a person's account in Claude for Government, the Compliance API reports creation as `user.created`, sign-ins as `user.signed_in`, a different role as `user.role_changed`, a different seat tier as `user.seat_tier_changed`, and removal or return of access as `user.deactivated` and `user.reactivated`. To follow an organization itself, look for `org.created` when it is set up, `org.renamed` when its name changes, and `org.deactivated` when it is deactivated. These belong to the API's Users and Organizations categories, which may grow.